A strategy consultant studying a meal-kit company has listed two other meal-kit sellers as its rivals. A colleague points out that customers have other ways to get dinner and that newcomers may be arriving.

Step 4, Competitive Intelligence, in the company research workflow of Anthropic's initiating-coverage skill (GitHub repository anthropics/financial-services) asks for a wider list of 5-10 competitors. It spans direct competitors with the same products or markets, indirect competitors offering substitute solutions, and emerging competitors, described as disruptors. The step also checks the 10-K filing for the company's own list of competitors.

Each competitor is then researched by visiting its website and reviewing its SEC filings if it is public. The researcher notes key products and positioning, identifies differentiators, and estimates market share if data is available.